About 6 months of professional and institutional claims, with member IDs and delivered once as CSV or Parquet to a readable path, suffices to build a payer's mapping while production access comes later. Claude asks for that extract when a payer can't grant direct access. Where the user simply can't say where claims are kept, the way in is the tool that analysts open to view a claim, and failing that, the data/IT owner of the claims warehouse. Both fallbacks belong to the LOAD-CLAIMS guide of the fraud-detection skill in anthropics/healthcare.